**I want to begin my prompt with `/var/log/syslog`. Won't Claude Code think that's a slash command?**

It won't. A leading `/` doesn't always make a prompt a command in Claude Code. When the prompt opens with a path like `/var/log/syslog`, Claude Code sends the whole thing to Claude as a regular message. The same applies when the first word after the slash begins with punctuation. A Lean doc comment, which opens with `/--`, goes through as normal text for that reason. A name like `/hepl` is neither a path nor punctuation, so an interactive terminal session answers it with `Unknown command`.